An architecture firm has just signed up for Claude Enterprise, and its operations director, Ines, has a problem. Dozens of architects already use Claude on Free, Pro and Max accounts that they opened with their company email addresses. She wants everyone in one workspace from the first day, without asking them to abandon their work.

Domain claiming fits this need. It lets Enterprise admins discover, claim and migrate existing personal Claude accounts (Free, Pro and Max) on a verified company domain into the Enterprise workspace. The firm consolidates its accounts on day one of the deployment, and the people on personal accounts can keep their work.

Domain claiming is supported on Claude Enterprise plans only. It makes no difference whether Ines's firm bought the plan directly through Anthropic or through the AWS Marketplace, because the feature works the same in both cases.